# Code review: elicitation handling in a JavaScript MCP server for Claude

This remote Model Context Protocol (MCP) server uses elicitation, meaning it asks the person using Claude for input during a tool call through a form or a link. It aims at specification version 2026-07-28. `sameLinkRequest` is the author's own helper.

```js
// package.json: "@modelcontextprotocol/sdk": "1.x"
let caps; // saved from the first call
caps ??= params._meta["io.modelcontextprotocol/clientCapabilities"];

const required = ["title", "notify"]; // notify is a boolean field
const notify = content.notify !== false;

if (!setupComplete) return sameLinkRequest();
```

**Dependency.** The 1.x line of `@modelcontextprotocol/sdk` stops at 2025-11-25. Move to `@modelcontextprotocol/server` 2.x; Python servers use `mcp` 2.x.

**Cached capabilities.** Claude states on each call which request kinds it can take, and the value can differ from one call to the next. Read it on every `tools/call`. When `elicitation` isn't declared, skip the request and return an ordinary result naming what's missing. A declaration doesn't guarantee that a person sees the request.

**The boolean.** Remove `notify` from `required`, since Claude doesn't treat a required boolean the same way everywhere. The comparison is also wrong, because a missing value reads as yes. In chat, an unticked checkbox can arrive as `false` and an empty optional field can be absent from `content`, and both mean no:

```js
const notify = content.notify === true;
```

A text field whose default the person cleared can arrive as an empty string, so handle that case as well.

**The repeated link.** Claude resends the tool call when the person continues from a link. If setup is unfinished, repeating the request shows them the identical prompt with no explanation. Return a tool error, a result with `isError: true`, that says what is missing.